Rogo, a finance research platform powered by Claude, produces decks and financial models and carries out research, according to its Claude Marketplace listing. The listing says that Rogo generates institutional-grade decks and financial models and that it conducts company and market research. The phrase "institutional-grade" is the listing's own description of that output.